"Can the server hand Claude's answer straight back to the phone?" asks the mobile lead of a pet-adoption app. The app's other endpoints all reply with a JSON body in one agreed layout, and she does not want a translation layer for the single endpoint that Claude powers.

When Claude's answer needs the format of an API response, structured outputs are the Claude Platform feature to use. The backend sends a JSON schema describing the agreed layout with its request, and Claude generates an API-ready response body in JSON that matches it. A typical layout has `status`, `data`, `errors`, and `metadata` fields.

With the Anthropic Python SDK, the team defines that layout as a Pydantic `BaseModel` class, passes the class as `output_format` to `client.messages.parse`, and reads the result from `response.parsed_output`. A supported model such as `claude-opus-5-6` is required.